Splitting Claude API workloads across separate organizations prevents a non-HIPAA workload from hitting `400` errors meant for a stricter setup. Those errors are not a complete guard in the other direction: a request to a non-eligible feature can succeed while the feature stays uncovered, and protected health information (PHI) must be kept out of it regardless. The arrangement involved, enforced for a whole organization at once, is HIPAA readiness.